**`block.type == "text"` as a filter**

`block.type == "text"` is the test that Anthropic's Python support chatbot applies to the content blocks of a Claude Messages API response to locate the reply. `next` yields the first block that passes, or `None`. The reply string is that block's `.text`, and a response with no match ends in an exception.

```python
text_block = next(
    (block for block in response_message.content if block.type == "text"), None
)
if text_block is not None:
    return text_block.text

raise Exception("An error occurred: Unexpected response type")
```